**Verifying the Claude Tag BigQuery connector**

The Claude Tag BigQuery connector is verified with two messages. In a channel where the connector is on, start a new thread and ask:

```text
@Claude what can you access from this channel?
```

BigQuery appears in the list once the connector is live. Next, confirm that a query runs against a dataset granted to Claude's service account:

```text
@Claude how many rows are in <dataset>.<table>?
```

Replace `<dataset>` and `<table>` with names from a granted dataset.